Repeating the same configuration days later produced different numbers in one Anthropic evaluation. A per-run cost of $85.77 USD in October 2026 became $89.06 USD in November for Claude Fable 5.1 orchestrating Claude Haiku 5.5 subagents. For Claude Sonnet 5.5 alone, the best of seven November runs (0.775 F1, with the worst at 0.669) was below the weakest of three October runs (0.783, with the best at 0.788). Anthropic has no known explanation for that drop and discarded none of those runs from its internal defect-search benchmark on Claude Managed Agents.